**Deciding what counts as normal for a monitored metric**

Before a script can call Claude about an unusual reading, it needs a definition of usual. The monitoring loop in Claude Academy's AI-native SDLC playbook averages 30 days of hourly readings to get the normal level, then calculates the standard deviation, written sigma (σ). Adding one σ to the mean gives the edge of the first range, adding two gives the edge of the second, and the pattern continues from there. These ranges, labeled 1σ, 2σ and 3σ, are called control bands.